Managed Agents is supported by the Anthropic C# SDK, the official Anthropic SDK for using the Claude API from C#. This support is in beta. It sits in the same SDK that offers tool use through the Messages API, the beta `BetaToolRunner`, and Microsoft.Extensions.AI `IChatClient` integration with function invocation.